`export ANTHROPIC_API_KEY="sk-ant-..."` sets a Developer API key, the secret for calling the Claude API, as an environment variable in the shell session where you run it:

```bash
export ANTHROPIC_API_KEY="sk-ant-..."
```

Replace the quoted placeholder with your own key. The setting covers the current session only. Applying it to every new shell, or setting it on Windows, is a separate procedure described under "API key" on the CLI authentication options documentation page.